The session viewer for Claude Managed Agents (beta) opens when you select a session from the Sessions page of the Claude Console, found at `platform.claude.com/sessions`. Only Developers and Admins can access the viewer. Before you pick a session, the list itself is informative: it covers every session in the workspace and gives each one's status, agent, token usage, cost, creator, and creation time.